A tilde in a path is not expanded by the SDK that runs self-hosted Claude Managed Agents (beta) workers. This matters on a Mac, where the read-only root volume stops `mkdir` from making `/workspace` and you create `~/workspace` in its place. Pass the absolute path that `echo ~/workspace` prints rather than the short form. On any new host, the working directory must already be present, and writable by the worker's user, when the worker launches.